**Fixed role names and the skipped pre-save check**

Fixed role names, such as `anthropic-efs-ingest`, are one of two cases in which Anthropic doesn't check a **Draining** bucket (one that workspaces used before but no longer use) ahead of a save. The other case is Claude Platform on AWS. There, selecting the Amazon S3 bucket for a workspace can succeed although Anthropic can't write to it. After removing a bucket's IAM roles in Enterprise Frontier Safeguards (beta), leave it unselected until the roles are back.